In the results of a Claude Platform batch, `succeeded` covers more than answered prompts. The same result type is given to a request that a safety classifier declined. The distinguishing mark is on the message: its stop reason is `refusal`. A batch of 200 Messages API requests could therefore show `succeeded` on all 200 entries while several of them were refused.